**`SetGoal` in tool policy settings**

`SetGoal` became the tool name used by `builtinToolPolicy` and `disabledBuiltinTools` in Claude Desktop v6.6395.0 (2026-11-17), a change for third-party deployments. It took the place of `ProposeGoal` in both settings. Existing entries didn't have to be rewritten for the update, because those that say `ProposeGoal` are still accepted.